Marta runs the website for a small regional theatre, and the volunteers who write show announcements need a box where they can format text, with bold headings and links, instead of typing raw markup. The site is written in JavaScript, and she has settled on CKEditor 5, a rich-text editor that comes in a free edition and a premium edition. She has never wired one in before.

The CKEditor plugin, listed in the Claude plugin marketplace on claude.com, is made for this job. It helps install, configure and integrate CKEditor 5 in any JavaScript project, and it handles both the free and the premium editions. Marta asks Claude for help adding CKEditor 5 to her project, and the plugin guides the process from installation through configuration and integration.